**A help-desk exchange about three stubborn Bundles**

**Developer:** I'm updating Bundle instructions with the Claude Tag API. Most updates work, but three Bundles won't cooperate. We're on Claude Enterprise, and I know that the API is in beta.

**Platform admin:** What comes back for each?

**Developer:** One gives `400` `bundle_on_call`, one gives `400` `bundle_attachment_not_supported`, and one gives `404`.

**Platform admin:** Those match the three kinds of Bundle that the API won't edit. The first is the Bundle that claude.ai attaches during an on-call setup. You can list it and read it, but its contents are closed to the API.

**Developer:** The `404` one never showed up in my list, either. It belongs to a single channel.

**Platform admin:** That's a channel's own Bundle. Claude Tag creates and manages those for itself, so the API neither lists them nor answers requests for them. People edit them in claude.ai.

**Developer:** And the second? Its targets look like ordinary channels.

**Platform admin:** Targets can mislead you. A Bundle attached to a project, or to a whole Enterprise Grid, has an unsupported attachment, and most of those have no Bundle target to list. Instructions, repositories, plugins, credentials, and domain entries are all locked, except that you can still delete credentials.

**Developer:** Who makes my edits, then?

**Platform admin:** Someone working in claude.ai. Organization owners and Claude Tag admins create, edit, and delete Bundles, though deleting one that a channel rule applies takes an owner. Channel managers and on-call members can make limited changes to some Bundles.